A career coach, Luis, has a client in sales who believes product jobs are closed to anyone without a technical background. Luis looks for a first-hand account from someone who made that move.

Jared Sires, once an account executive, offered one in Anthropic's June 5, 2026 article about the tools he built with Claude Code. He said he would have been "pretty surprised" to hear a year earlier that he would be a go-to-market product manager at Anthropic, because he "never had the technical chops to be in these conversations."

Sires credited Claude for the change. With it, he said, he could design and build things that improved both his own day-to-day workflows and those of his broader team, and he had space to work more creatively and strategically.